**Staying compatible with Claude Code's declared redirects**

For compatibility with Claude Code, an MCP server's authorization server needs to allow one redirect form that RFC 8252 section 8.3 advises against. Claude Code lists that form in its Client ID Metadata Document (CIMD), which holds the registration details the authorization server fetches during `/authorize`. Because Claude Code picks an ephemeral port at runtime, the `redirect_uri` check should compare this form without the port, the same treatment that loopback IP addresses get. The form in question is `http://localhost/…`.